A mail administrator corrects a wrong verdict on an email and wonders whether the correction goes anywhere. At Doppel, according to Anthropic's customer case study, it can start the self-healing loop that improves detection. The loop begins from outside signals: a customer correcting a verdict, an analyst reclassifying an alert or a new threat vector. Claude triages each signal to decide whether the gap lies in how Doppel understands email threats or in the pipeline itself. For gaps in understanding, Claude diagnoses the miss and proposes a detection change, and a separate Claude validator checks that the change generalizes beyond the example. Changes that hold up against the evals, Doppel's evaluation tests, go to a person for final sign-off, and the improvement carries through to Doppel's faster models.